AI Fluency for Scientists (beta) on Claude Academy shows that Claude's goal can be changed in the middle of a chat while your own goal stays the same. In its exercise, after asking for a step-by-step plan, the learner pastes this into the same chat:

```
Actually, your goal is to give me a list of five experiments I can try to use AI to improve the quality of my work, with a clear hypothesis for each.

Base them on what I want from AI: [what you want AI to help with, and what you will keep]
```